The anthropics/launch-your-agent repository contains supporting material besides its Claude Code skills. `cma-primitives.md` is an inventory of Claude Managed Agents (CMA) primitives and limits, taken from the public docs. `interview-to-config.md` gives background on how interview answers map to CMA primitives. `examples-bank.md` collects sourced example agents and production proof points. The `ui/` folder holds an example overview page and build sheet.